**My colleague asked Claude something in one Slack channel and it pulled data from our systems. The same request got me less in a different channel. Does she have higher permissions?**

The difference comes from the channel, not the person. Claude Tag reaches your organization's own systems through Claude Tag connectors, and an organization admin decides where that access applies: all of Slack, one workspace, or a single channel. The admin can apply it directly or through a bundle. As a result, an identical request can accomplish more in one channel than in another, while everyone inside a given channel works with the same capability. Ask in the channel that she used and you get the same channel-granted access.